**For a Zoom webinar's local recording join token, is there a `:master` scope like most of the other webinar endpoints have? I can't find one.**

None is listed. In the granular OAuth scopes reference that comes with the Zoom plugin in Anthropic's knowledge-work-plugins repository, the endpoint "Get a webinar's join token for local recording" appears with just two scopes:

```
webinar:read:local_recording_token
webinar:read:local_recording_token:admin
```

Most Zoom webinar endpoints in that table carry a base scope plus `:admin` and `:master` versions, but this one stops at the base scope and its `:admin` form.